**Q: Budgeting question. When I first cache tool definitions with the Claude API, is that write billed at the normal input rate?**

It's billed above that rate. With prompt caching, cache writes carry a 25 percent markup over base input pricing, so storing your tool definitions costs more than sending them as ordinary input.

The markup pays back on the second request that hits the cache. From there the cached prefix keeps lowering what you pay for those definitions, and stable definitions can be reused across thousands of requests. That quick payback is why a high-volume agent can reasonably enable prompt caching on its tool definitions from the start. The price of a cache read differs by model, so use your model's rate in the budget.